Whether a Claude Desktop on 3P (third-party) managed-configuration key works with a further kind of deployment, beyond MDM profiles, the local configuration file and bootstrap servers, is shown by a badge next to the key in the configuration reference. For the majority of Connection keys, that marker is present and reads "Admin Console". `inferenceBedrockRegion` and `inferenceVertexProjectId` are two keys that have it. Coverage is not complete: `inferenceGatewayApiKey` is a Connection key that is listed without the badge.